**The refusal-fallback middleware excludes the `fallbacks` parameter**

The Anthropic SDK refusal-fallback middleware, which retries refused Claude Fable 5 turns from the client, is mutually exclusive with the server-side `fallbacks` parameter. A client uses one or the other. An app that has installed the middleware and also wants to send a server-side `fallbacks` request needs a separate client instance without the middleware, as in this Python example.

```python
from anthropic import Anthropic, BetaRefusalFallbackMiddleware

middleware_client = Anthropic(
    middleware=[BetaRefusalFallbackMiddleware([{"model": "claude-opus-4-8"}])],
)

plain_client = Anthropic()
response = plain_client.beta.messages.create(
    model="claude-fable-5",
    max_tokens=1024,
    messages=[{"role": "user", "content": "Hello, world"}],
    betas=["server-side-fallback-2026-06-01"],
    fallbacks=[{"model": "claude-opus-4-8"}],
)
```